**Worked example: bringing a new Claude API telemetry destination online**

Priya wants the Claude API to send OpenTelemetry spans to her team's collector. She needs a destination, the record that gives the API an OTLP endpoint and its authentication.

Her first request to add one through the CLI fails. Her shell has `ANTHROPIC_API_KEY` set. On the Claude API, the SDK and the CLI send that key in place of a sign-in or token, so she clears it:

```bash
unset ANTHROPIC_API_KEY
```

The same advice holds for requests that change or delete a destination. Her next attempt succeeds.

Seconds later, her dashboard is still empty. She confirms that the destination is enabled and covers the workspace she is calling from. Spans from a workspace can take as long as a minute to arrive once coverage starts, so she waits before investigating further.

Delivery then fails with "Invalid address". That error points to a hostname that doesn't exist or has no public IP address, and hers resolves only to a private one. Had she seen "Temporary DNS failure", the lookup itself would have failed, perhaps from a DNS server error. She switches to a publicly resolving host and enters the header values again, as a host change requires.

Two errors remain. A 404 sends her to the path in the **OTLP endpoint URL**, the field to check along with the **Traces endpoint URL**, and she finds a typo. A 401, which like 403 usually means a wrong authentication header, leads her to a mistyped credential.